Switching clouds after Claude for Microsoft 365 is deployed in Claude for Government (early access) takes three steps: remove the Office add-in in the Microsoft 365 admin center, download its manifest file again for the new cloud, and deploy that new file. Settling on the cloud ahead of the first deployment avoids this. A DoD tenant appends `dod`, a GCC High tenant appends `gcch`, and a GCC tenant can append `gcc`, as the value of `?officecdn=` on the download address:

```text
https://<claude-for-government-host>/office/manifest-fedstart.xml?officecdn=dod
```